Delete the agent behind a cron schedule in Claude Managed Agents (beta), and the consequence arrives at the next scheduled trigger, which finds no agent and ends the scheduled deployment for good. Archive the agent instead, and the deployment ends within the same operation, with no wait for a trigger. The timing differs, but in both situations no deployment run is written, so the list of runs holds no failed entry for the event. The outcome in each case is an automatically archived deployment.